Before trusting a report of dropped reasoning, confirm that the Claude API is actually applying the preserved-thinking check, which rejects or drops `thinking` blocks whose earlier conversation was edited on models like Claude Fable 5.1. A three-request proof exists for this purpose, and a non-zero exit code means the check is not running. That proof is the `--self-test` option of `drop_block_probe.py`. The same Python 3 script also replays captured conversations with the controls enabled, recording each drop and its cause by turn and by conversation.